**Git (MCP reference server)**

Git is a current official reference server for the Model Context Protocol (MCP), whose servers give Large Language Models (LLMs) secure access to tools and data sources. The Git server provides tools for three kinds of work on Git repositories: reading them, searching them and manipulating them. Its source code is in `src/git` of the `modelcontextprotocol/servers` GitHub repository.